**Worked example: tightening a permissive computer from the Enterprise Admin Console**

An admin manages Claude Code 2.1.337 from the console. A signed-in developer's Linux computer has managed settings with four permissive items. The admin works through what the console's JSON can do about each one.

**A broad `Bash` allow rule.** The console has no means of removing a local allow rule, but a deny or ask rule from either side is applied first. While Auto mode is available, its check ignores the broad rule in Auto mode and plan mode and reviews each command. The admin plans to set `permissions.disableAutoMode`, which stops the check, as turning off **Allow Auto mode** would. Commands would then run unprompted, so an ask rule goes in.

**`files.example.com` in `sandbox.network.allowedDomains`.** Leaving the host off **Allowed egress hosts** isn't enough. Sandboxed commands can reach hosts in that local list, and hosts in local `WebFetch(domain:…)` allow rules. The admin denies the host by name.

```json
{
  "permissions": {
    "ask": ["Bash"]
  },
  "sandbox": {
    "network": {
      "deniedDomains": ["files.example.com"]
    }
  }
}
```

**A path in `sandbox.filesystem.allowRead`.** A console denial doesn't work here. The local list persists, and sandboxed commands can read that path even when the console settings deny it.

**An `Edit` allow rule for a folder.** On Linux, naming that folder, or one that contains it, in the console's `sandbox.filesystem.denyRead` still leaves it readable to sandboxed commands.

The JSON settles the first two items. The last two remain while the computer's managed settings hold those entries.